# Bringing agent sandboxes back in every environment

A code-review product uses self-hosted Claude Managed Agents on Kubernetes with separate staging and production environments. The server upgrade is underway, and the component that manages sandboxes is still scaled to zero. The developer wants to know when and how to revive it.

That component is the dispatcher, and upgrading the sandbox chart starts it again. This step comes only after the server chart's `helm upgrade` succeeds. From the new archive's top directory, the command is:

```bash
helm upgrade cma kubernetes/chart --namespace cma -f cma-values.yaml --wait
```

It runs once per environment. Each run uses that environment's Helm release name, namespace, and sandbox values file in place of `cma`, `cma`, and `cma-values.yaml`, so this team runs it twice.

One case differs. A cluster on GKE 1.36.3-gke.1767000 or later with sandboxes on the `v1alpha1` API follows steps specific to its GKE version instead. Every other cluster uses the command above.